**I've already disabled the worktree creation hook for our Claude Desktop SSH sessions. Is there a second setting I need to hunt down for the removal hook?**

There isn't. Whatever turns off the remote host's `WorktreeCreate` hook turns off its `WorktreeRemove` hook too. Two settings do this:

* `EnterWorktree` added to `disabledBuiltinTools` in Claude Desktop's configuration, which covers every host.
* `disableAllHooks` in a host's Claude Code managed settings, which covers that one host.

`WorktreeRemove` is the hook that can delete a session's folder when a user deletes the session (Claude Desktop 19.28495.1 or later). If you go the managed settings route, follow "Add a key to Claude Code managed settings", since new managed settings can replace Claude Desktop's policy, including the sandbox.